**Does the media socket in the Zoom plugin's RTMS bot retry the same way as the signaling socket? That's how I read it, but I'd like to confirm before copying the code.**

It does. In the Zoom plugin's RTMS (Real-Time Media Streams) bot example, `connectMediaWithRetry(mediaUrl, signalingWs)` follows the signaling pattern: up to `config.connection_max_attempts` tries, a wait of `config.connection_retry_delay_ms` between them, and a thrown error if all of them fail. That error reads `Failed to connect media WebSocket after ${config.connection_max_attempts} attempts`.

The media version does extra work after a successful connection. It subscribes to streams first, then starts the keep-alive, both on the media socket:

```javascript
const ws = await connectMediaSocket(mediaUrl);
console.log('[MEDIA] Connected successfully');
subscribeToStreams(ws);
setupKeepAlive(ws);
return ws;
```